Where is the current tree size in a consistency proof response from the beta Access Transparency transparency log? None of the three top-level fields is a size. The size travels inside the latest signed checkpoint that the proof extends to, delivered as the string field `checkpoint`. The proof itself, a list of base64 hashes ordered as RFC 9162 defines, arrives in `hashes`. The third field identifies the object: `type`, fixed at `transparency_log_consistency_proof`. This is the shape returned by the Compliance API's `GET /v1/compliance/transparency_log/consistency`.